**Platform status of extended thinking for a multi-cloud rollout**

*Our architecture review needs a status per platform. Where is Claude's extended thinking stable, and is Bedrock any different?*

The status is stable on every platform that lists it, seven in all:

- Claude API
- Claude Platform on AWS
- Amazon Bedrock
- Amazon Bedrock (bedrock-runtime)
- Microsoft Foundry
- Claude Models on Google Cloud (Anthropic managed)
- Claude Models on Google Cloud (Google managed)

Both Bedrock entries carry the same status as the others. Add two caveats for the review. Extended thinking, the fixed budget set with `budget_tokens`, is also deprecated and intended for earlier models where adaptive thinking isn't available. Support depends on the model too: one without extended thinking returns a 400 for `thinking.type` `enabled`.